`claude agents`, `@<repo>`, and `claude --bg` each give you a way to choose the directory where a Claude Code background session runs. You can open agent view (research preview) by running `claude agents` inside the target directory. You can instead open it in a parent directory and mention a child repository as `@<repo>` in the prompt. From the shell, you can also `cd` into the directory and start the session directly:

```bash
claude --bg "<prompt>"
```